A data analyst at an insurance broker has been asked for a read-out on how AI answers cite and characterize the firm next to its rivals. He has nothing to create or change, and he only wants to know which actions fetch information in Claude.

In the AthenaHQ plugin for Claude, the listed retrieval tools have names that begin with `get_`. AthenaHQ is a platform for measuring and improving how brands appear across AI answer engines, and these tools include:

- `get_ai_search_value`
- `get_attribute_metrics`
- `get_attribute_time_series`
- `get_attributes`
- `get_brand_facts`
- `get_citation_rate_cumulative`
- `get_citation_rate_time_series`
- `get_competitor_attribute_metrics`
- `get_competitors`

Citation rate has both a cumulative tool and a time series tool, and two tools concern competitors. For Claude-authenticated sessions, Claude-sourced answer text and the prompt, source and finding records derived from those answers are excluded from returned results, while other supported engines remain available.